**When a number in the weekly summary looks wrong**

A surprising figure in a metrics summary, such as a fall in onboarding conversion, is worth understanding before colleagues see the report. The person who requested the summary can continue the same conversation and ask for a closer look, for instance at the point in the onboarding flow where Mixpanel shows people dropping off. Digging into a specific metric this way is a follow-up use of Claude in Chrome, the browser extension for users on paid plans.